**Office-hours notes: Amazon Bedrock questions about linking an AWS account to Anthropic**

Three teams brought questions about Enterprise Frontier Safeguards (EFS) and zero data retention (ZDR) on Amazon Bedrock. All three had assumed that they would click **Link account** in Anthropic's Verification Portal. For EFS or ZDR on Amazon Bedrock, those self-serve steps don't apply, and the link starts from AWS.

**Team one offers ZDR to its end customers.** There is a dedicated setup procedure for ZDR for end customers, and that is the one to follow. Two things precede any link: a plan for how to separate eligible traffic, and a conversation with the Anthropic account team.

**Team two wants ZDR on Amazon Bedrock for the company's own use.** The starting point is a question to the account team about how to begin.

**Team three offers EFS to its customers.** EFS on Amazon Bedrock has its own procedure too. This team also has an internal Anthropic organization next to the one that serves customers, and an engineer had noticed that clicking the organization name at the bottom of the portal's sidebar switches organizations. The answer was to leave that switch alone for now. As long as the internal organization is not linked to the customer-serving one, switching to it in the portal can block the link, and so can opening the portal from it.

An attendee asked whether any other case falls outside the self-serve steps. One does: when a company's own customers use Claude through its product on Claude in Microsoft Foundry, the account team links the Foundry organization, and the company doesn't link the Azure subscription itself.